**Q: S3 exporter for Claude Desktop logs is set up. I'm looking for one big log file at the top of the bucket and can't find it. Where do the logs land?**

They arrive as separate files under a time-based path. With the `awss3/claude` exporter configured with `s3_prefix: desktop` and `marshaler: otlp_json`, the OpenTelemetry Collector writes logs from Claude Desktop on third-party (3P) as OTLP JSON files under:

```
desktop/year=<YYYY>/month=<MM>/day=<DD>/hour=<HH>/minute=<mm>/
```

The leading `desktop` matches your `s3_prefix` value. Two things have to happen before the files appear: you restart the collector after adding the exporter, and someone then runs a task or a Code session.